**Q: We keep hearing about "Claude for Government." What is it exactly, and where does it run?**

Claude for Government is Anthropic's FedRAMP High authorized product, FedRAMP being the U.S. federal authorization program for cloud services. Users work in the Claude Desktop app, which gives them both Chat and Claude Code. Behind that app, the product connects to a dedicated government environment that sits inside Palantir's FedRAMP High boundary. Claude Code is included in the Claude for Government Desktop app, and its sign-in and inference run through that same boundary. Anthropic notes that there is no web-based experience or mobile access for Claude for Government, so the desktop app is where people use it.